An engineering coach has a dashboard full of numbers about AI-assisted coding and a meeting tomorrow where managers will ask what to do about them.

The sample Claude Code Productivity Report in Anthropic's `claude-code-monitoring-guide` repository shows how metrics can become recommendations. MultiEdit has a very high acceptance rate (92%) but relatively low usage, so the report suggests a 30-minute workshop on complex editing scenarios. To control spending, it proposes cost guardrails: alerts for sessions exceeding 5,000 tokens, meant to identify potential optimization opportunities. The Write tool has a lower acceptance rate (65%), which the report reads as room for better prompt engineering. The MultiEdit and Write actions each trace back to a reported acceptance rate. Because these recommendations rest on sample data, the coach should apply the reasoning to the team's own numbers instead of repeating the conclusions.